Tomasz writes software for a library network. His tool has a parameter called `code`, and he realizes the name alone does not say whether it means a branch code or a catalog code. He wants Claude to have a plain explanation of each argument.

In version 1 of the MCP Python SDK, used to build Model Context Protocol servers, each tool parameter is described with `Field(description="...")`, imported from `pydantic`. These field descriptions help Claude understand how to use the tool.

```python
from mcp.server.fastmcp import FastMCP
from pydantic import Field

mcp = FastMCP("LibraryMCP", log_level="ERROR")
hours = {"N1": "9 to 5"}

@mcp.tool(
    name="branch_hours",
    description="Return the opening hours of a branch."
)
def branch_hours(
    code: str = Field(description="Code of the library branch")
):
    return hours[code]
```

Tomasz installs `"mcp[cli]<2"` for his own project, because the `FastMCP` import fails on version 2 of the SDK.